Some Claude Enterprise choices are costly or impossible to take back. Personal accounts brought in from the company's email domain, members who must be re-provisioned after organizations merge or split, access that shifts when a live group mapping changes, and conversations already deleted are the consequences to plan for. They trace to four settings that call for added care during rollout: domain claiming, organization topology (the number of organizations run), group structure, and data retention.